Members of the public can't log in with their Claude accounts to an app that was only just registered. At that stage, access is restricted to the people set as the app's test users. For anyone else to get in, Anthropic has to review the app, which follows the developer publishing it. This restricted starting state is called testing, and every new OAuth app for signing in with Claude, a beta feature of Claude Platform, begins there.